A community theater has an agent, built on Claude Sonnet 5, that works the screen of its aging lighting-cue editor to enter changes after rehearsal. The volunteer who maintains it updates the model to Claude Opus 5.6 and leaves the rest alone.

The feature involved is computer use, and its declaration needs updating. A Claude Opus 5.6 request has to declare the `computer_toolset_20260801` toolset. Keeping an earlier tool version can return a 400 error, no matter which model the code started from.

Renaming the tool isn't the whole job here. For code migrating from Claude Opus 5, 4.8, 4.7, 4.6, 4.5 or 4.1, or from Claude Sonnet 5, the toolset also changes the agent loop. Since the theater's agent comes from Claude Sonnet 5, the volunteer should plan to revise that loop along with the declaration.